# Checklist: upgrading self-hosted Claude Managed Agents on Docker Compose

Use this list for hostnames, disk space, and startup blockers when taking a Docker Compose deployment of self-hosted Claude Managed Agents to 0.20.0.

## Search for dotless hostnames (from 0.17.0 or earlier)
A dotless hostname is a bare name such as `proxy`.

- **It appears in an `issuer_url`, a vault credential, or a URL that an existing session uses.** The name stops resolving after the upgrade, but don't rename it, since tokens and credentials depend on it. Open `docker-compose.yml` and map the name to its address under `extra_hosts` for `cma-server`. Repeat the mapping for any `cma-egress` service.
- **It names any other outside host.** Replace it with the fully qualified name.

## Remove settings that block startup (from 0.17.0 or earlier)
These rules hold on Kubernetes as well. Release 0.20.0 won't start until each is fixed.

- Move an `http://` issuer in `issuer_url` to HTTPS.
- Change a secret manager address from `http://` to `https://`, including values in variables like `AWS_ENDPOINT_URL`.
- Stop granting `admin` to everyone through `default_role` or a group pattern like `*`. Assign it to named groups, and tell other callers that a lower role shows only what they created.
- Replace the sample server API key `<pick-a-strong-server-api-key>`, which is public knowledge.

## Budget disk space (from 0.16.0 or earlier)
Each session has a `/workspace`, and it usually remains for 7 idle days. Leave room for these, or shorten the period in `.env`:

```bash
CMA_SANDBOX_WORKSPACE_KEEP=3d
```